**Risk register: switching Claude on at the Slack workspace level**

*Change under assessment.* A Claude Enterprise organization will apply the Terraform code below with Anthropic's provider. It works through the Claude Tag API (beta, Claude Enterprise only), which manages Claude's settings in Slack. An organization owner connected the workspace recently.

```hcl
data "anthropic_beta_claude_tag_slack_workspace" "main" {
  find_one_by = {
    slack_workspace_id = "T01ABCD2EFG"
  }
}

resource "anthropic_beta_claude_tag_slack_workspace" "main" {
  id = data.anthropic_beta_claude_tag_slack_workspace.main.id

  settings = {
    enabled = true
  }
}
```

The data source turns Slack's workspace ID into Claude Tag's `slws_` ID, and the resource uses that ID.

**Risk A: the reach is wider than expected.** The workspace value turns Claude on in every channel that doesn't set its own value. Channels with their own value aren't covered by it. *Action:* make sure reviewers know this scope before approving.

**Risk B: spending has no Claude Tag cap.** Until someone saves a limit in claude.ai, Claude Tag has no monthly limit of its own. *Action:* check the Claude Tag spend limit ahead of the apply.

**Risk C: stored workspace settings are lost.** The block lists only `enabled`, so the first apply clears the other stored workspace settings, and they can't be restored. *Action:* add each setting to keep, or import the workspace.

**Risk D: someone destroys the resource by mistake.** Impact is low, since the workspace and its settings stay in Claude Tag.

**Risk E: someone destroys the resource as a rollback.** Because the settings are kept, the stored `enabled = true` remains after the destroy. *Action:* don't list a destroy as the way to back this change out.